A site reliability engineer calls Claude Code from a script many times a day. One of the tool servers in his configuration is slow to answer, and every run used to sit waiting for it.

Claude Code 2.1.89 made two changes to how it waits for MCP servers, the programs that supply outside tools. First, connections to servers given through `--mcp-config` are bounded at 5 seconds instead of blocking on the slowest server. Second, `-p` mode (print mode) can skip the MCP connection wait entirely with an environment variable:

```bash
MCP_CONNECTION_NONBLOCKING=true claude -p
```

For his `--mcp-config` servers, the 5-second bound keeps the slow one from holding up a run indefinitely. For `-p` jobs where he wants no connection wait at all, he sets `MCP_CONNECTION_NONBLOCKING=true`.